Claude Opus 4.8 is priced at $5 / MTok for input and $25 / MTok for output, where MTok stands for one million tokens. Those are the base prices. The Batch API discounts both sides by 50%, so batched requests to Claude Opus 4.8 work out to $2.50 per million input tokens and $12.50 per million output tokens.